**Before and after: sales work at Anthropic with Jared Sires's tools**

Anthropic's June 5, 2026 profile of Jared Sires contrasts sales work before and after two tools he built. One is CLAFTS (Claude Drafts), a Gmail application that drafts customer replies with the Claude API. The other is an internal Sales plugin for Claude Cowork.

| Area | Before | After |
|---|---|---|
| Email time | With 600 or 700 accounts and 10 to 15 calls a day, Sires answered email until 9 or 10 p.m. every night | Sires estimated CLAFTS saved two to three hours a day; the article also gives 10–15 hours per week |
| Product facts | He searched Slack, Google Docs, internal knowledge bases and developer documentation | Answers are tied to whatever shipped most recently rather than to what he happened to remember |
| New hires | Each spent weeks figuring out their own workflow | A new hire can install the plugin on day one and have 20-plus skills |

Accuracy, not time, was the change Sires cared about most. The article explains why: Anthropic ships product changes every 24 to 48 hours, and customer questions tend to land on recent details such as batch API SLAs, prompt caching discounts, model pricing and SDK behavior.

The plugin's skills arrive already wired into the tools the sales team uses: Salesforce, Intercom, Gong, Google Calendar, Gmail, Google Drive and BigQuery.

Sires summarized the email change this way: "Before CLAFTS, I felt like I was doing more administrative work than actually spending time with customers. After CLAFTS, I was actually able to do more of what I wanted to do, which is sales."